The memory-management skill, part of the productivity plugin in Anthropic's GitHub repository anthropics/knowledge-work-plugins, tells Claude to always decode shorthand before acting on a request. It sets out a tiered lookup in four steps:

```
1. CLAUDE.md (hot cache)     → Check first, covers 90% of cases
2. memory/glossary.md        → Full glossary if not in hot cache
3. memory/people/, projects/ → Rich detail when needed
4. Ask user                  → Unknown term? Learn it.
```

The hot cache is the short working-memory file of frequently used names and terms, while `memory/` is the deeper store behind it.